**Q: A bug tagged 12 of the 500 requests in our message batch for customers to pay. Do we owe anyone a refund, and should we rerun all 500?**

No refunds, and no full rerun. With Linked billing (beta on the Claude API), a request in a message batch that's marked for a linked customer is refused, and nobody is billed for it: not the customer's Claude organization and not yours. Those 12 come back `errored` with an `invalid_request_error`.

The refusal is confined to the mislabeled requests. The remaining 488 run as usual and are billed to your organization in the normal way. Resend only the 12, this time with `bill_to` set to `self` or without `billing_policy`.